**Will Claude go quiet at some point while I replace a Claude Tag channel with Terraform, and how many applies is it?**

It takes three applies on `anthropic_beta_claude_tag_slack_channel`, and there can be a gap:

1. Set `deletion_protection = false`. Add `enabled = false` if Claude is on in the old channel.
2. Put the new channel's IDs in `slack`.
3. Set `deletion_protection = true`, along with the `enabled` value that the new channel needs.

When step 1 sets `enabled = false`, Claude is off in the new channel between the second and third applies. The second apply removes the old channel from Claude Tag, which can't be undone, and its sessions and memory don't move over. The Claude Tag API is a beta that only Claude Enterprise organizations can use.